**My overnight research agent just kept fetching pages and ran up a bill. Can Claude Managed Agents stop itself at some dollar figure?**

Yes, give the session a budget. In Claude Managed Agents (beta header `managed-agents-2026-04-01`), a session budget is an enforced spend cap that applies to one session. It exists because an agent left unattended has no natural point at which cost makes it stop. A research task with web search can wander into another hundred fetches, and a coding loop can keep retrying a flaky test until morning. With no ceiling, the invoice is where you find out. You set a maximum list cost when you create the session, and it has to be set then, because a session created without a budget can never gain one.